**Expensify in tax-season-organizer**

Within Anthropic's Small Business plugin, the tax-season-organizer skill treats Expensify as read-only search. In quarterly mode it takes category-grouped expense totals for the deduction side of the estimate. It also has Claude search for expenses with no receipt attached and report both their total and their count, on the reasoning that an expense without a receipt is a deduction that may not hold. Expensify does not carry contractor payee detail suitable for a 1099 list, so the skill says not to build one from it.